**Q: I assumed Claude is supposed to read all of the prior-auth-review-skill's files up front before it touches a request. Is that how it's set up?**

It is set up the opposite way. The SKILL.md of the `prior-auth-review-skill`, in Anthropic's anthropics/healthcare repository, tells Claude to open the subskill files only at the point where they are needed and not to pre-read the whole skill at startup. The subskills are the two stages of the prior authorization review, Intake & Assessment and Decision & Notification. The instruction appears in capitals in the architecture outline:

```
ONLY REVIEW THE SUBSKILL FILES WHEN THEY ARE NEEDED, DONT PRE-READ THE WHOLE SKILL ON BOOTUP
```